**Abacum as a Claude plugin: what it connects and who it serves**

Abacum describes itself as "the AI-native business planning platform." It is listed as a plugin in the Claude marketplace at claude.com/marketplace/plugins/abacum-ai, where the offer is that a user can ask Claude about their business and get answers straight from their Abacum data.

According to that listing, the plugin opens four kinds of financial data to Claude: actuals, budgets, forecasts and scenarios. Actuals are recorded results, budgets and forecasts are planned or expected figures, and scenarios are alternative versions of a plan. The listing says that Claude also gets the model logic behind every number, so the access covers how a figure is produced as well as the figure itself. "Model" here refers to the business planning model and not to a language model.

The listing calls this access "governed" and states one rule for it: "Claude can only reach what your Abacum user can see." The boundary of what Claude can reach is therefore the visibility of the person's own Abacum account.

Three uses are named for the plugin. A user can track performance against budget, see the variance behind what moved, and compare scenarios. Variance is the difference between two figures, such as a budgeted amount and an actual one. All three uses run, in the listing's words, "on the same numbers your team plans on."

The intended audience is FP&A (financial planning and analysis) teams, finance teams, and the business leaders who plan with them.